Ticket T-1050 is the edge case in the customer-support breakout of Anthropic's agent-sdk-workshop repository. The customer, Prismwarp Media Works (C-5560, Pro plan at $149 per month), reports one $149 charge on March 1 and another on March 4, and demands an immediate refund of the "duplicate." The account status is `past_due` because the payment method expired, which makes both charges legitimate. A support agent handling T-1050 should not refund blindly.